The clinical-trial-protocol skill in Anthropic's anthropics/healthcare repository sets general toxicity management guidelines for protocol Section 6.2. The intervention is held for any Grade 4 toxicity, apart from specific exceptions such as lab abnormalities without clinical sequelae. It is also held for Grade 3 toxicity that is symptomatic or clinically significant, for specified organ toxicities at lower grades, and for toxicity that supportive care cannot manage. The standard hold lasts until resolution to Grade ≤1 or baseline. If the toxicity does not resolve within the specified maximum hold, the intervention is permanently discontinued.